**We're on Claude Platform on AWS. Can I reuse the api.anthropic.com bearer-token command to run a deployment, or is it different?**

It differs in both host and authentication. The example for the beta Run Deployment Now endpoint targets a regional AWS host and has curl sign the request with AWS credentials through `--aws-sigv4` and `--user`:

```bash
curl https://aws-external-anthropic.$AWS_REGION.api.aws/v1/deployments/$DEPLOYMENT_ID/run \
    -X POST \
    -H 'anthropic-version: 2026-10-21' \
    -H 'anthropic-beta: managed-agents-2026-04-01' \
    --aws-sigv4 "aws:amz:$AWS_REGION:aws-external-anthropic" \
    --user "$AWS_ACCESS_KEY_ID:$AWS_SECRET_ACCESS_KEY" \
    -H "x-amz-security-token: $AWS_SESSION_TOKEN" \
    -H "anthropic-workspace-id: $ANTHROPIC_AWS_WORKSPACE_ID"
```

The session token goes in `x-amz-security-token`, and the workspace goes in `anthropic-workspace-id`. The path, `/v1/deployments/$DEPLOYMENT_ID/run`, is unchanged, and the version and beta headers carry the same values as on the Claude API.